**Q: I'm a designer and curious: did an AI agent change anything for people like me at Block?**

It changed prototyping. Bradley Axen, Block's Principal Data and Machine Learning Engineer, said in Anthropic's case study that the barrier for a designer to turn an idea into a working prototype used to be so high that designers often didn't try, and that it was now "almost entirely gone." His example was a designer saying, "Here's a web page in Figma. Let's make a functioning version," and the tool doing it. With codename goose, Block's open source AI agent running on Claude in Databricks, Block designers could build and test functional prototypes before sharing them.